Logging a glass of water from Control Center, a Lock Screen button, or the Action button is possible when a widget that Claude made has a control, which triggers the widget's main action. Some widgets lack a control, and Claude can add one when asked. Setup happens in Control Center: tap "+," then "Add a Control," find Claude, select the control, and pick the widget. In Claude for iOS, where custom widgets are a beta feature for Pro, Max, and Ultra plans, this control is called "Widget action."